The Claude Team plan for scientists discount changes the billing cycle of an annually billed Claude Team plan when it is applied partway through the annual term. In that case the plan switches to monthly billing at the discounted rate, which is $0 per user per month for Standard seats and $15 per user per month for Premium seats. The discount can be applied only by a verified applicant to a Team plan that they manage.